A missing data source should degrade only the part of a portfolio review that depends on it. So when no portfolio system is connected, Claude is instructed to continue with whatever the advisor provides and label gaps "— pending [connector]" rather than leave blanks. Beforehand it states, "This is where I'd make a call out to [system] to pull [holdings/performance], but it isn't connected in this session," and offers a document-store search before asking for an uploaded export (CSV/PDF), a custodian statement or a paste. Anthropic's portfolio-rebalance-review skill, in the Claude for Financial Advisors plugin, calls this the Connector Placeholder Convention.